A contract engineer asked to vary a flange dimension that, it turns out, does not control the geometry in his client's model. He wants to know whether those versions count as failures in the results.

They do not. The design-space-explore skill in Anthropic's Claude for Manufacturing plugin runs a parametric check in its step 2, which can find that a requested parameter isn't driving the CAD model. Variants that would have varied only that parameter are recorded as `status: skipped`, with `status_detail` pointing back to `requested_not_driving`.

The skill keeps skipped and failed apart because they are different facts. A failure, recorded as `regeneration_failed`, is a model limitation discovered at generation time. A skip is a configuration that was never viable to attempt. The engineer's flange versions belong in the second group.